# SIP Connected Audio scopes listed only as `:master`

`sip_connected_audio:write:trunks:master` is one of five SIP Connected Audio scopes that have no `:admin` counterpart in `granular-scopes.md`, the granular OAuth scope reference of the partner-built Zoom plugin for Claude in anthropics/knowledge-work-plugins. All five concern the `trunks` or `numbers` resources. "List SIP trunks" is not among them: its scope, `sip_connected_audio:read:trunks`, is listed with both `:admin` and `:master`.

```
sip_connected_audio:write:trunks:master    Assign SIP trunks
sip_connected_audio:delete:trunks:master   Delete a SIP trunk
sip_connected_audio:read:numbers:master    List SIP trunk numbers
sip_connected_audio:write:numbers:master   Assign numbers
sip_connected_audio:delete:numbers:master  Delete all numbers
```